**Side by side: `files`, `generated_files` and `artifacts`**

Besides its text, a claude.ai message returned by the Compliance API (Get chat messages, for Claude Enterprise organizations only) can list uploaded files, files made by tools, and artifacts. Each kind has its own array.

| | `files` | `generated_files` | `artifacts` |
|---|---|---|---|
| Origin | Attached by the user, as claude.ai stored it | Created by the assistant through tool use during the conversation | Generated or updated by the assistant in its response |
| Examples | PDFs, images, spreadsheets, documents, pasted text | PDFs, spreadsheets, slide decks | Code, Markdown |
| Fields in a sample entry | `id`, `filename`, `mime_type`, `size_bytes`, `md5`, `created_at` | `id`, `filename`, `mime_type`, `size_bytes`, `md5` | `id`, `version_id`, `title`, `artifact_type` |
| Value used to download | `id` | `id` | `version_id` |
| Can be `null` | Yes | Yes | Yes |

Format does not separate the first two columns, since PDFs and spreadsheets occur in both. What separates them is who produced the file.

The first column has an exception. Uploads typically arrive on user messages, but `files` on an assistant message can also include files that Claude gave the user from a session in the cloud. Code that labels every `files` entry as a user upload will mislabel those.

The download row pairs a value with an endpoint: each array has its own content endpoint, and the value goes to the endpoint of the array that listed the entry. For an artifact that value is the `version_id`, not the artifact `id`.

The last row matters to parsers. A sample response may drop the empty arrays for brevity, but any of the three can arrive as `null`, so check before iterating.